Waiting until a transcript is needed before fetching it is risky for sessions that came from scheduled tasks. By then the user may have deleted the task, something possible at any time, and the sessions that its runs started would be deleted too. The Compliance API cannot restore them afterward. The practice that guards against this loss in a Claude Enterprise organization is a regularly scheduled export of whichever scheduled task transcripts the organization must keep, run through the Compliance API's remote session endpoints.